When a Model Context Protocol (MCP) client sends `resources/templates/list`, the server replies with a result whose `resourceTemplates` array describes templates for the resources it makes available. Each entry must carry a `name` and a `uriTemplate`. An entry may add `title`, `description`, `mimeType`, `icons`, `annotations` and `_meta`. In schema version 2026-07-28, the type of these entries is called `ResourceTemplate`.

```json
{
  "uriTemplate": "file:///{path}",
  "name": "Project Files",
  "title": "Project Files",
  "description": "Access files in the project directory",
  "mimeType": "application/octet-stream"
}
```